**Where does `contentMode` go?**

*Anthropic Java SDK, OpenTelemetry. I want `OpenTelemetryContentMode.CONTENT` plus a specific tracer provider on a single client. Which builder takes which?*

They sit at different levels. `tracerProvider(...)` is set on the `OpenTelemetryOptions` builder, while `contentMode(...)` is set on the nested traces options, which you reach through `envOptions.traces()` and hand back with `.traces(...)`:

```java
var envOptions = OpenTelemetryOptions.fromEnv();
var client = AnthropicOkHttpClient.builder()
    .fromEnv()
    .openTelemetry(envOptions.toBuilder()
        .tracerProvider(tracerProvider)
        .traces(envOptions.traces().toBuilder()
            .contentMode(OpenTelemetryContentMode.CONTENT)
            .build())
        .build())
    .build();
```

The three `build()` calls close the traces options, the OpenTelemetry options and the client, in that order. Both `toBuilder()` calls begin from `envOptions`, so the options read by `OpenTelemetryOptions.fromEnv()` carry over apart from the two you set.